Wedding planners upload guest lists to a Go app, and Claude runs code that saves a seating spreadsheet. To get hold of it, the developer has been scanning Claude's reply text for anything that looks like a filename.

No scanning is needed, since the Anthropic Go SDK lists the written files in the result itself. The non-beta `CodeExecutionTool20260521Param` returns a `BashCodeExecutionToolResultBlock`, and `b.Content.Content` on that block holds one `FileID` for each file Claude wrote. Because `b.Content` is a union, `b.Content.Type` is checked first.

```go
case anthropic.BashCodeExecutionToolResultBlock:
    if b.Content.Type == "bash_code_execution_result" {
        for _, output := range b.Content.Content {
            fileIDs = append(fileIDs, output.FileID)
        }
    }
```

Each collected ID then goes to `client.Files.Download(ctx, id, anthropic.FileDownloadParams{})`. That call returns an `*http.Response`, whose `Body` the app copies to disk and closes.